The `{skill-name}` part of `/skills/{skill-name}/` is the name of an Agent Skill, and the whole path is where the Claude API copies that Skill's files in the code execution container. An Anthropic Skill uses a name such as `pptx`. A custom Skill uses the `name` from the YAML frontmatter of its `SKILL.md`. The `skill_01...` ID that you pass as `skill_id` in the Messages API `container` plays no part in the directory name.